**Worked example: a teacher asks to differentiate "G5 U2 L3"**

Suppose a science teacher names an OpenSciEd lesson as "G5 U2 L3" and uploads nothing. The `k12-lesson-differentiation` skill (anthropics/k12-teacher-skills), which produces tiered versions of a lesson, calls this Scenario B3. Its instructions for the Learning Commons Knowledge Graph (KG) connector apply as follows once the standard has been resolved.

The teacher gave a curriculum position, so Claude is to use `ordinalName`, the most precise lookup mode. The shorthand is expanded first, and `find_curriculum_lessons` receives:

```
author="OpenSciEd"
ordinalName="Science Grade 5, Unit 2, Lesson 3"
```

Had the teacher given only a title, the call would carry `lessonName="<words from the lesson title>"` in place of `ordinalName`. That value holds distinctive content words with no grade, unit or lesson numbers, and results arrive best-match-first.

If more than one candidate comes back, no materials are fetched yet. Claude echoes each candidate's `fullOrdinalName` and `lessonName` so that the teacher can confirm which lesson is meant. After confirmation comes:

```
find_materials_for_lesson(lessonIdentifier)
```

Six things are extracted from the response:

- the anchoring phenomenon
- the unit driving question
- this lesson's investigative phenomenon or question
- the lesson's position in the unit storyline
- which science and engineering practices (SEPs) and crosscutting concepts (CCCs) are foregrounded
- any routines or activity structures used

The same request takes another path when the KG is not connected. Claude proceeds from best knowledge and adds this footer to the teacher plan, where PE stands for Performance Expectation: *"Generated without the Learning Commons KG. PE grounding, OpenSciEd alignment, and progression reflect general best practice."*